**I've got some really big log files, and I've been pasting them whole into Claude Code so Claude sees everything. I keep running into "Request too large". Is there a better habit?**

Give Claude the file's path instead of its contents. When you reference a large file by path in Claude Code, Claude can read it in chunks. Large pasted content is one of the usual reasons a request body goes over the API's 32MB limit, along with tool results and attachments, and that limit is what `Request too large` reports.

For a session that has already hit the error, run `/compact`. If the message says `compacting cannot make it fit`, press Esc twice to step back past the paste, or run `/clear`.